Type checking turns red across a lease-review tool for landlords right after the `anthropic` Python SDK 1.x is installed. The tool annotates its PDF inputs, its transport and proxy settings and a file-size limit with names from the 0.x SDK, and several of those names no longer resolve.

Version 1.x replaces them, and each edit is mechanical:

| 0.x name | 1.x replacement |
|---|---|
| `BetaBase64PDFBlockParam` | `BetaRequestDocumentBlockParam` |
| `Transport`, `AsyncTransport`, `ProxiesTypes` | the corresponding `httpx2` names |
| `READ_MAX_BYTES` | `DEFAULT_MAX_FILE_BYTES` |

`httpx2` is the maintained fork of `httpx` that serves as the HTTP layer in 1.x. Using its type names means importing it directly, so the project should declare `httpx2>=2.0` as a dependency. After the renames, rerunning `pyright` or `mypy` is a good cross-check, since nearly every missed call site appears as a type error on 1.x.